**Request parameters and addresses that changed on Claude Platform in early 2026**

Several names that developers type every day were added or moved within a few weeks. This passage groups them by what they affect.

*Where you work.* The Claude Console has been at `platform.claude.com` since January 12, 2026. Visiting `console.anthropic.com` triggers an automatic redirect, which keeps older links and bookmarks functional.

*How output is shaped.* Structured outputs, the feature that holds responses to a schema, exited beta on the Claude API on January 29, 2026. The models covered were Claude Sonnet 4.5, Claude Opus 4.5 and Claude Haiku 4.5. The release removed the need for a beta header, expanded the supported schemas and improved grammar compilation latency. Its status differed by platform, because Amazon Bedrock and Microsoft Foundry still had the feature in beta at that point. The same release renamed the setting:

| Before | After |
|---|---|
| `output_format` | `output_config.format` |

Existing beta users did not have to switch at once. They could continue with the beta header for a transition period.

*Where inference happens.* February 5, 2026 brought data residency controls to the Claude API. The `inference_geo` parameter specifies where model inference runs. Selecting US-only inference costs 1.1x pricing, and that rate is stated for models released after February 1, 2026. The three models named above for structured outputs were all available before that cutoff, while Claude Opus 4.6 (February 5, 2026) and Claude Sonnet 4.6 (February 17, 2026) were released after it.